The Timebase Atlas plugin on the Claude marketplace, made for a knowledge graph of industrial data, lists two groups of components besides the one named Atlas. The first group holds eight task components: bind-historian-tags, build-domain, build-library, calculate-properties, connect, explain-model, map-instances and query-atlas. A second, separate group holds four: architect, builder, domain-analyst and reviewer.